**Preventing a Claude Code downgrade when moving to stable**

Moving a native Claude Code installation to the `"stable"` channel can install an older build than the one in use. To block that, give the updater a lower limit equal to your current version, so that neither the background updater nor `claude update` will install anything beneath it. The setting that holds this limit is `minimumVersion`. It restricts what gets installed and has no effect on whether Claude Code launches.